**My MCP server asks the user for input partway through a tool call. If I'm testing it by hand with mcpdo in a terminal, what will I see?**

You get the question inline. `mcpdo`, the experimental connection client in the `@modelcontextprotocol/inspector` package, treats three situations as an elicitation, meaning a question from the server mid-call: a legacy `elicitation/create` request, a modern MRTR round, and a task that reaches `input_required`. On an interactive TTY it prompts you right there. In form mode you answer one prompt per field and then get a review step. In URL mode `mcpdo` prints the URL and waits until you confirm that you finished. Inline prompting needs a TTY; with `--format json` or without a TTY, the call is parked on the daemon instead.